The developer behind a language-tutoring app wants a weekly chart of how much Claude her company uses and what it costs. She notices an `.analytics` accessor in the SDK, reads that it serves Claude Enterprise, and concludes that her Console organization is shut out.

Two different APIs share that accessor. One is the Claude Enterprise Analytics API, meant for Claude Enterprise organizations. The other is the Usage and Cost Analytics API, which serves Console and Claude Enterprise organizations alike. It is reached through two paths in the Anthropic SDKs:

- `client.beta.organization.analytics.usage`
- `client.beta.organization.analytics.cost`

Her chart should draw on these two, with usage from the first and cost from the second. The shared `.analytics` prefix doesn't make them part of the Claude Enterprise Analytics API. The two APIs are separate, and her Console organization is served by the usage and cost one.